**The `force` parameter of Stop Work**

`force` is the only body parameter of the Claude API's beta Stop Work endpoint (`POST /v1/environments/{environment_id}/work/{work_id}/stop`), which stops a work item in a self-hosted environment. It is an optional boolean, and its default value is `false`. Setting it to `true` stops the work item immediately and skips graceful shutdown. A request body that asks for the immediate stop looks like this:

```json
{
  "force": true
}
```